**Writing a helper that estimates cache-hit cost as `input_price * 0.10`. It matches our Claude Opus 4.7 bill. Safe to ship for every model?**

No. The multiplier is right for Claude Opus 4.7, where a prompt cache read costs 10% of the base input price, but eight models have lower rates:

- **2.5% of base input:** Claude Fable 5.2, Claude Mythos 5.2, Claude Fable 5.1, Claude Mythos 5.1
- **5% of base input:** Claude Opus 5.6, Claude Opus 5.5, Claude Sonnet 5.6, Claude Sonnet 5.5

Take Claude Opus 5.6 at $4 per million input tokens. Your helper would return $0.40 per million tokens read, while 5% gives $0.20. For Claude Fable 5.2 at $8, it would return $0.80 where 2.5% gives $0.20. Look the rate up per model.